Margit leads engineering at a regional bank that wants one Claude agent to serve both a website assistant and a voice service. She asked her team for "the fastest configuration" and expected one name back. The Claude Cookbook notebook "Latency Optimization on the Claude API", published November 2, 2026, shows why there may be no single answer. It ran a multivariate test of 32 agent settings: prefetch and bigger pages, each switched on or off, crossed with eight model settings (Haiku 5.5 at medium and high effort, Sonnet 5.5 at every effort, and Opus 5.5 with fast mode at every effort). Every setting ran all 154 tasks for three rounds. Of the 32, 25 cleared the 95% accuracy bar, yet none was fastest on every latency measure. Margit's team should test levers in combination and rank the passing settings separately for each product.